**Strange pattern: Claude API calls for one tenant are being refused while every other tenant is fine. Each has its own user profile. Can Anthropic act on just one?**

Yes. Anthropic can place a restriction or a ban on an individual user profile, and either of those is called an enforcement action. For as long as the action is open, Anthropic can refuse some or all inference requests that carry that profile's ID. Requests for your other end customers are unaffected, which matches what you see.

Retrieve the profile with `GET /v1/user_profiles/{id}` and read `enforcement_status` and `enforcement_actions`. Those fields don't show every possible reason for a refusal, and on Claude Platform on AWS they don't always report actions.